# Questions and answers: unattended work in Claude Code 2.1.292 and 2.1.293

**What happened in 2.1.293 when a cloud session's container restarted with a `/loop` wakeup pending?**
If the restart lost a pending `/loop` wakeup or scheduled task, the session stayed asleep and Claude was not told. Version 2.1.290 had shipped a fix for this, and 2.1.293 reverted it.

**Was anything else reverted in that release?**
Yes. In 2.1.281 the auto mode denial message had been changed to tell Claude that a denial covers the outcome and not only the exact command. Version 2.1.293 undid that change.

**Do routine runs stop for approval when they publish an artifact?**
Version 2.1.292 changed scheduled and Run now runs so that a new artifact visible only to the user is published without asking. Approval is still requested for artifacts that ask for connectors or other access. The same release let the Artifact tool list up to 200 published artifacts at once, up from 50.

**Why did the self-hosted runner's polling interval change?**
Several replicas serving one environment could poll at the same moment when the orchestrator slept a constant 5 seconds. In 2.1.293 the sleep between polls became 4 to 6 seconds so that they stop doing so.

**Is there a ceiling on `claude_code.at_mention` events?**
Since 2.1.293, this OpenTelemetry logging emits no more than 100 agent events and 100 MCP-resource events each time a prompt is read.